**Two cents either way, or up to half a dollar**

A prompt-side cost of $0.020 USD covered both a per-message effort change and a mid-conversation system message on a cached 101,000-token conversation. Changing top-level effort raised the single request to $0.41 USD, and editing the system prompt raised it to $0.50 USD, an edit that can also draw a 400 error on the Claude API when earlier thinking is returned. These list-price numbers belong to Claude Opus 5.5 in Anthropic's October 2026 Messages API test.